A measurement budget, in Claude API cost optimization, is a single approved amount of spend that covers all the runs needed to measure the work. Those runs include the baseline, which records the starting point, and the validation pass for each cost lever that is tried. Every one of them exercises the model and is paid for in real API money. The alternative to one overall budget is approving each run separately, with its expected cost stated beforehand.